**Session statuses in Claude Managed Agents**

Session status in Claude Managed Agents takes one of four values. `idle` means the session is waiting for input or for a tool confirmation. `running` means it is working. `rescheduling` marks a transient retry. `terminated` means that an unrecoverable error occurred or that the session was archived. Finishing a task does not terminate a session: one that simply completes its work goes to `idle`.